A documentation bot first has Claude generate a product summary, then answers questions using it. The developer's eval runner builds the summary once and asks each question five times. Scores look steady within a run, yet they jump whenever the summary is regenerated.

The `/claude-api hillclimb` workflow in Claude's `claude-api` skill explains the gap. Reps, the repeated runs of each eval prompt, tighten only the noise they re-sample. A runner that reuses a once-built generated artifact across reps leaves that artifact's build variance untouched. His five reps sample variation in the answers and none in the summary, so the steady scores understate the noise. The same reasoning governs a no-change control run: where a stochastic build sits between the change being tested and the score, the control must re-run the build as well as the scorer.